**Q: I'm new to multiagent sessions in Claude Managed Agents. Do I need to design a whole team of agents before I can try delegation?**

No. The smallest useful roster, meaning the list of agents a coordinator may delegate to, is the agent itself. In Managed Agents (beta), add a `multiagent` block whose only roster entry is `{"type": "self"}`. In the Python SDK, this argument goes to `client.beta.agents.create(...)`:

```python
multiagent={"type": "multiagent_20261001",
            "subagents": {"type": "enabled", "predefined_agents": [{"type": "self"}]},
            "workflows": {"type": "enabled"}}
```

That is the recommended starting point when work splits into independent pieces, such as several sources to research. You need no second agent definition yet. Cheaper workers on smaller models come as the next step, listed beside the `self` entry.